Migrating every handler in a codebase to new response helpers is a large, repetitive edit across many files. Claude Code can break a job like this into between 5 and 30 units, present a plan for your approval, and then run each unit in a worktree of its own, where it opens a pull request or reports on the outcome. The command that does this is `/batch`, used as in `/batch migrate every handler to the v2 response helpers`.